Tool runner support reaches past the Opus and Sonnet families to nine more Claude models. This beta helper in Anthropic's SDKs, which runs tools and manages the conversation during tool use, accepts the Fable models `claude-fable-5-2`, `claude-fable-5-1`, and `claude-fable-5`. It accepts the Mythos models `claude-mythos-5-2`, `claude-mythos-5-1`, `claude-mythos-5`, and `claude-mythos-preview`. The supported Haiku models are `claude-haiku-5-5` and `claude-haiku-4-5-20251001`.